A single order placed in Shopify and settled in Stripe is one sale, not two. Adding revenue from both tools would count it twice, so a growth report should rely on one revenue source and say which one it used. Claude receives this instruction, headed "Do not double-count across sources," from the growth-pulse skill, which belongs to Anthropic's Small Business plugin and reports on whether an owner's growth engine is working.